10K Advisors, which refers to itself as 10K, is a consultancy for Claude and Salesforce that was founded in 2016. It appears in the Claude Marketplace's service partner directory with the Select tier label. In its listing, 10K says: "We help companies turn AI from promise into production, backed by a decade of enterprise delivery."